**Workers on a separate machine need the TLS proxy's address**

When workers live on a different machine from a self-hosted Claude Managed Agents server, they connect through the TLS proxy that you put in front of the server, at its `https` address. Workers that share a machine with the quickstart stack use `http://127.0.0.1:8400`. Pick where to run the admin CLI accordingly, because it contacts the server at whichever address you choose. That address goes to `cma-server-admin bootstrap` in the `-base-url` flag.